A reply that closes with "I'll…" or "let me know when…" promises work that hasn't happened. Closing plans, analyses, questions, and next-step lists signal the same thing. To catch these endings, Claude Fable 5.1 can be told to inspect its final paragraph and perform the outstanding work through tool calls, which includes retries after errors and finding missing information itself. This check is part of Anthropic's autonomy block for system prompts, which also says:

```text
Do not stop because the context or session is long. End your turn only when the task is complete or you are blocked on input only the user can provide.
```